The Skill fields `display_title`, `latest_version`, and `source` all change when Claude API requests to the Skills API stop sending the `skills-2025-10-02` beta header. Code renames `display_title` to `display_name` and `latest_version` to `latest_version_id`. Because `source` turns from a string into an object, code reads `source.type` and stops comparing `source` to a string. Without the header, two of these fields look like this:

```json
{
  "latest_version_id": "skver_01AbCdEfGhIjKlMnOpQrStUv",
  "source": {"type": "custom"}
}
```

Stored epoch-microsecond versions are replaced with the version's `id` or with `latest`.